**We're a shop of about a dozen people and I'd be doing all the interviews myself. What process would Claude suggest for us?**

For a business under roughly 25 people, the job-post-builder skill in Anthropic's Small Business plugin works on the basis that there is no recruiter and no skip-level interviewer. Its default is two owner-run stages plus a work sample, laid out in this order:

1. A 20-minute screening call
2. A working interview
3. A short final talk on terms and start date

Claude offers this default when you don't yet know your interview process, and it is told to confirm the plan with you before proceeding.